An engineering consultancy on Claude Enterprise wants one internal archive tool that gathers event history along with conversations, uploaded documents, projects and the user list. The developer has been hunting through Claude Console for a credential broad enough to read all of it.

That breadth is full Compliance API access, and the credential for it is a Compliance Access Key. It is created in claude.ai, not in Claude Console, by the primary owner or an organization owner. Full access means the Activity Feed (the record of organization activity) plus chats, files, projects, sessions, users, organization metadata, and organization settings.

The developer's next move is to ask one of those owners to create the key in claude.ai. It has the form `sk-ant-api01-...`. The other key type, a Console Admin API key created by an organization admin, is the route for Activity Feed access.